**"Create a custom webpage" on Claude Academy**

"Create a custom webpage" is a Claude Academy use case. It shows how a person works with Claude to build a portfolio site that showcases their work and then learns how to deploy that site live, all without writing a line of code. Claude Academy labels the use case as Personal and lists its length as 15 minutes.